Open employee leaves can carry deadlines under the Family and Medical Leave Act (FMLA), the California Family Rights Act (CFRA), paid family leave (PFL) and the Americans with Disabilities Act (ADA). Monitoring those leaves and sending alerts at decision points is a job that Claude for Legal (`anthropics/claude-for-legal`) runs on a schedule. The agent responsible is Leave Tracker, part of the `employment-legal` plugin. A lawyer reviews and verifies what it reports.